**Our best analyst has a process that nobody else really knows. What's Anthropic's argument for how Claude Cowork helps with that?**

Anthropic's deployment guide covers this under scale. When an expert's workflow lives in a Claude Cowork skill, which is an encoded workflow telling Claude how a team does something, the guide argues that it stops being tribal knowledge and becomes organizational infrastructure. Its examples include the playbook a top account executive uses to prep for renewals and the format a RevOps lead built for pipeline reviews.

Two effects follow, in the guide's account. Consistency improves because everyone runs the same playbook, and the playbook itself compounds as the team refines it.